Claude 3 Haiku is the model used throughout the Bedrock Edition of Anthropic's Prompt Engineering Interactive Tutorial. The tutorial's README described it as Anthropic's "smallest, fastest, and cheapest model." At the time it was written, the README also said that Anthropic had two other models, Claude 3 Sonnet and Claude 3 Opus, both more intelligent than Claude 3 Haiku, and it named Claude 3 Opus as the most intelligent of them.